Passing back a `compaction` block works as usual when an async tool call was running at it, with one added rule for threshold compaction (beta) on the Claude API: keep every original message before the block. The rule holds even after the call ends. Without those messages, the API can't pair the call's later `tool_result` blocks with the call and returns the `unexpected tool_use_id` error. You may drop them at a later `compaction` block that has a summary and had no call running at it.